Building an eval is not always possible right away, and a Claude API team in that position can still choose to release a speed change. Options that are least apt to shift the answers are offered first, though none is safe untested. Comparing earlier and later outputs next to each other on a sample of real inputs costs little and gives some evidence. Whatever the team decides, `/claude-api latency-optimize` marks the diff, the report and any commit message "quality not checked".